**Resumable Messages on Claude: streaming only? On by default?**

Neither. It's a beta that a request has to enable, with the beta header `resumption-2026-10-08`. Once enabled, a response can pause at `max_tokens` or the server timeout, and you can resume the turn whether or not you stream.

Without streaming, the paused response holds finished blocks in `content` and, when resuming is possible, `{"type": "available", "token": "..."}` in `stop_details.resumption`. With streaming, the token comes in the `message_delta` event.

The beta runs on the Claude API, Claude Platform on AWS, Microsoft Foundry, Claude Models on Google Cloud (Anthropic managed and Google managed) and Amazon Bedrock. Bedrock excludes AWS GovCloud, and `bedrock-runtime` supports InvokeModel only, not Converse. Use a supported model, such as `claude-fable-5-2`, `claude-mythos-5-2`, `claude-opus-5-6` or `claude-sonnet-5-6`.